**Inherited and assigned workspace access on Claude Platform**

Two layers of roles govern a Claude Platform organization. The organization role (admin, billing, developer or user) describes a member's standing in the whole organization. The workspace role describes their standing in one workspace, a unit that separates a project, environment or team. A workspace role reaches a member by inheritance or by assignment.

**Inheritance.** Organization admins are Workspace Admin in every workspace without anyone adding them. Organization billing members likewise receive Workspace Billing automatically. Holding the organization `billing` role is the only path to Workspace Billing, which nobody can assign by hand.

**Assignment.** Organization users and developers are added manually, one workspace at a time, with one of four roles:

* Workspace Admin
* Workspace Developer
* Workspace Limited Developer
* Workspace User

The default workspace has no member list, because access to it follows the organization role.

**Inherited access is mostly fixed.** While a member remains an organization admin or billing member, they cannot be removed from a workspace and their workspace role cannot be edited. The single exception is that a billing member may be upgraded to Workspace Admin. Every other adjustment starts with a change to the organization role.

**Crossing between the groups.** A user or developer promoted to admin or billing gains automatic access to all workspaces. In the other direction, an admin or billing member demoted to user or developer loses the inherited access and keeps only the workspaces where a role had been assigned manually. For example, a demoted admin who was once given Workspace Developer in a staging workspace retains staging and loses the other workspaces that had been open through the admin role.